The dpa-review skill, part of the privacy-legal plugin in Anthropic's claude-for-legal repository, walks every Data Processing Agreement through nine core terms, clause by clause. They are roles, processing scope, subprocessors, security measures, breach notification, audit rights, international transfers, deletion/return and liability. For each term, the skill's table states what to look for and the common fights, along with the matching playbook field where there is one.